When a customer of a résumé-writing service stops paying after a trial, the billing job suspends the account locally. The Python developer wants the same job to record the suspension on Claude Platform and drop the tag that grouped the customer with other trial users. Both live on the customer's user profile, the record for that end customer, and a single update in the Anthropic Python SDK handles them:

```python
client = anthropic.Anthropic()

profile = client.user_profiles.update(
    profile_id,
    external_user_details={"account_status": "suspended"},
    metadata={"trial_cohort": ""},
)

print(profile)
```

Here `profile_id` is the `uprof_` ID stored at creation. Setting `account_status` inside `external_user_details` replaces the stored value with `suspended`, recording the service's own decision. The empty string for `trial_cohort` deletes that metadata key. Fields that the call doesn't send remain unchanged.